An organization can stop error reports and most usage events from Claude for M365 for users who sign in with a Claude account. The effect begins only after the add-in loads the organization's settings, which leaves sign-in events and early Sentry session records able to go out. Some telemetry remains afterward, including metrics sent to Anthropic and feature-flag requests, and members of deployments managed from the Enterprise Admin Console are unaffected. The control is the organization's Claude setting that turns off third-party analytics.